# Usage analytics for Claude for M365

Claude for M365 is the set of Office add-ins that bring Claude into Excel, PowerPoint, Word, and Outlook. An enterprise administrator who deploys these add-ins can bring their usage data into the company's own business intelligence (BI) or reporting pipeline through the Claude Enterprise Analytics API.

The API returns aggregates, meaning summarized usage figures, at three levels:

- **Per user**: usage summarized for each person.
- **Per surface**: usage summarized by the place where Claude was used.
- **Per organization**: usage summarized for the organization as a whole.

Endpoints, request shapes, and aggregation windows are described in the Claude Enterprise Analytics API reference guide at support.claude.com.

## The sign-in condition

Whether the API applies depends on the deployment mode. In the Anthropic first-party mode, users sign in with their Claude accounts directly and requests go straight to Claude. The Claude Enterprise Analytics API covers Claude for M365 usage in this mode only.

The other mode routes requests through a third-party platform: Amazon Bedrock, Google Cloud Vertex AI, Microsoft Foundry, or an LLM gateway. For such a deployment, usage and spend are tracked in the cloud provider's billing console and in the gateway's logging. Those two sources take the place of both the Analytics API and the CSV exports offered in the Claude admin console.

An administrator who plans a reporting integration therefore confirms how users connect to Claude for M365 before building against the API.